**Q: My manager cares about correct labels more than cents. Does it matter for quality when our agent switches effort and gains a tool?**

In Anthropic's August 2026 triage-agent test on Claude Sonnet 5, timing moved cost while accuracy stayed about the same. Both changes break the prompt cache, and they were tried at different points relative to compaction, the step that summarizes a long context.

| Timing of changes | Labels correct (of 20) | Cost per session |
| --- | --- | --- |
| No changes | 14.2 | $0.81 USD |
| Mid-session | 14.2 | $0.95 USD |
| First request after compaction | 14.2 | $0.75 USD |
| Request that triggered compaction | 14.7 | $0.92 USD |

The first three groups had five sessions each on August 24, and the last had six on August 25.